# Troubleshooting: Claude Desktop shows an unexpected card at a gateway spend limit

**Symptom:** Your LLM gateway blocks a user who has spent their budget, but Claude Desktop shows a general error, a card about another problem, or a Code tab card without your message.

**Likely cause:** The gateway answered with `429`, `401`, `403` or `400` rather than `402`. Find the card that the user reports.

- **Credentials, sign-in, or permissions card (Code):** the status was `401` or `403`.
- **Invalid request (Code):** the status was `400`.
- **Server is temporarily limiting requests (Code), or Stopped by a limit (Claude tab):** the status was `429`. The app can retry for about three minutes or longer first, unless the response carries `x-should-retry: false`.
- **Spend limit reached (Code) with Stopped by a limit (Claude tab):** Claude Desktop 20.24353.0 or later shows this pair when a `429` or `400` error has `type` set to `budget_exceeded` and a message that says "budget exceeded".
- **Spend limit reached (Code) from a Claude apps gateway's `429`:** local Code sessions outside WSL include the gateway's message in version 4.23118.0 or later. Other Code sessions, from version 19.9903.0, show `Ask your admin for a higher limit.` where the gateway's message would be.
- **Something went wrong, with a Try again button (Claude tab):** if the gateway sent `402` and your message appears in this card, the app is older than 4.4212.0. Update it.

**Fix:** Return `402` at the limit. Both tabs then show a **Billing issue** card with the gateway's message beneath the app's explanation, given version 4.4212.0 or later for the Claude tab.